The Admin API fields `safeguards_storage` and `transcripts_storage` should name the same bucket for a Claude Platform workspace with Enterprise Frontier Safeguards (EFS). If they name different buckets, Transcripts and Safety Cases might not arrive. Transcripts are readable copies of prompts and responses. A company creating the workspace therefore sets both fields to its one bucket:

```text
safeguards_storage  -> your bucket
transcripts_storage -> the same bucket
```